**Where does Claude sit in Cogent's product? One step, or everywhere?**

Claude is present at every step. The Cogent case study on claude.com says that fixing a vulnerability depends on three things going right in order: understanding what is actually exploitable, deciding which issues deserve immediate attention, and then resolving them. Most security teams, it notes, handle all three manually. Cogent automates the whole chain by building the end-to-end remediation stack itself and then embedding Claude as the reasoning layer in each of the three stages, which the company calls investigation, prioritization and remediation.